**Worked Example: Two Users Move from Claude Chat to Cowork**

Consider two hypothetical people using Claude's Memory feature, which works across chat and Cowork in the cloud. One is on the Max plan, and the other works at a company on the Team plan.

**The Max user.** Max is one of the plans where memory is on by default, along with Free, Pro, and Ultra. This user talks through a project with Claude in chat and then moves to Cowork to start a task. Whatever Claude remembers from chat comes along into Cowork, so those points do not need to be explained again.

Suppose the same conversation touched on the user's health. The user has not turned on "Include sensitive topics in memory", so that subject stays out of memory. Health and beliefs are the examples given of topics that are excluded unless this setting is on.

**The Team user.** The second person starts from a different position. On Team, as on Enterprise, memory is off for individual users until they turn it on, and admins control its availability in Organization settings. Two things therefore matter: what the admins have made available, and whether the user has switched memory on. Once memory is available and turned on, what Claude remembers in chat accompanies this user into Cowork as well.